**Making the emails look like the shop**

A ceramics studio has a green and cream website and a hand-drawn logo, yet the emails it sends through beehiiv look nothing like either. The owner wants customers to recognise the studio when an issue arrives.

In the Claude marketplace's Beehiiv plugin, `brand-newsletter` handles this. It sets three things to match the publication's brand colours and style: the post theme, the post template theme and the footer. It can work from a site URL, from a logo or from colours that the user provides.

So the owner has a choice of starting points. She can add the plugin to Claude and give it the studio's web address, share the logo, or state the green and cream directly, then ask for the newsletter to be matched to that brand.